**Q: A coworker told me prompt caching makes every Claude request cheaper and faster. Is that true, or is there a catch?**

There is a catch: it does not help every request. Prompt caching lets Claude save the processing work done on your input and reuse it later. Requests that use cached content execute more quickly, and you pay less for the processing that reuses cached work.

Both benefits depend on repetition. Prompt caching only helps when exactly the same content is sent repeatedly. The initial request writes the work to the cache, and the follow-up requests that repeat the content read from it. If every request your app sends to Claude contains entirely new content, there is no earlier work to reuse.